**I created one MCP tunnel, but cloudflared printed "Registered tunnel connection" four times. Did I start duplicates? Right after launch, my log search showed nothing at all.**

Both observations are normal for the Docker Compose quickstart of MCP tunnels on Claude Platform (research preview). A working stack shows four `Registered tunnel connection` lines from `cloudflared`. It also shows one `route configured` line from `mcp-proxy`, the proxy container, for `echo`, the route to the sample MCP server.

The early empty result is a matter of timing, since the containers need a few seconds to start. Rerun the log checks when they come back blank:

```bash
docker compose logs mcp-proxy | grep "route configured"
docker compose logs cloudflared | grep "Registered tunnel connection"
```